**Worked example: ELISA data to a LIMS upload file**

The instrument-data-to-allotrope skill, in the bio-research plugin of Anthropic's knowledge-work-plugins repository, includes an illustrative example in which a user asks: "Convert this ELISA data to a CSV I can upload to our LIMS". A LIMS is the lab system that will import the file.

**Instrument coverage.** ELISA is one of six categories in the skill's table of key instruments, with SoftMax Pro, BMG MARS and MSD Workbench. SoftMax Pro also appears under plate readers, beside EnVision, Gen5 and CLARIOstar. The other four categories are cell counting (Vi-CELL BLU, Vi-CELL XR, NucleoCounter), spectrophotometry (NanoDrop One/Eight/8000, Lunatic), qPCR (QuantStudio, Bio-Rad CFX) and chromatography (Empower, Chromeleon). An instrument outside this table may be in the complete list, `references/supported_instruments.md`, which also gives Vendor enums.

**The steps in the example.** Claude parses the plate reader data, generates a flattened CSV and validates it against common LIMS import requirements. A flattened CSV is a 2D table in which each measurement becomes one row with metadata repeated. The columns in the example are:

- `sample_identifier`, `well_position`, `measurement_value`, `measurement_unit`
- `instrument_serial_number`, `analysis_datetime`, `assay_type`

**Available tools.** The skill's `scripts/` folder holds four scripts. The main conversion to the Allotrope Simple Model (ASM) is `convert_to_asm.py`, and `flatten_asm.py` turns ASM into a 2D CSV. Output quality is checked by `validate_asm.py`, while `export_parser.py` generates standalone parser code.